Unified Claude is on by default for new Claude Enterprise organizations. The feature is Anthropic's one experience for chat and Cowork, and its default state was set out in the Claude changelog entry announcing general availability. Existing organizations were treated separately in that entry, with a default-on date of November 16 unless an admin opts out for now.